**Q: I already use `azure.identity` in my Python services. How does it plug into Anthropic's SDK for Claude in Microsoft Foundry, and which scope string do I pass?**

Pass `https://ai.azure.com/.default`. Wrap `DefaultAzureCredential` with `get_bearer_token_provider`, then give the result to `AnthropicFoundry` through `azure_ad_token_provider`. Microsoft Entra ID authentication must be enabled on the Foundry resource first.

```python
from anthropic import AnthropicFoundry
from azure.identity import DefaultAzureCredential, get_bearer_token_provider

token_provider = get_bearer_token_provider(
    DefaultAzureCredential(), "https://ai.azure.com/.default"
)

client = AnthropicFoundry(
    resource="example-resource",
    azure_ad_token_provider=token_provider,
)

message = client.messages.create(
    model="claude-sonnet-5-6",
    max_tokens=1024,
    messages=[{"role": "user", "content": "Name three sorting algorithms."}],
)
print(message.content)
```

Swap `example-resource` for your resource name. The `model` value is the deployment name, which matches the model ID unless you chose a custom name.